**Q: I'm curious what sits underneath `ant`. Is there a library it depends on, and could I swap in another version of it while developing?**

Yes on both counts. The `ant` Claude Platform CLI is built on the Anthropic Go SDK, whose repository is github.com/anthropics/anthropic-sdk-go. For swapping versions, the CLI's own repository, anthropics/anthropic-cli, includes the `./scripts/link` script, which links the CLI against a different version of that SDK. As one example from CONTRIBUTING.md, this form points the CLI at a local copy of the SDK:

```sh
$ ./scripts/link ../path/to/anthropic-go
```